**Group Policy: granting Log on as a service for Claude Desktop**

**Log on as a service** is the Windows user right that the `NT VIRTUAL MACHINE\Virtual Machines` group must hold for Claude Desktop's virtual machine to start. To grant it through Group Policy, add the group to that right in every Group Policy Object that defines it for these devices. If any policy names the group under **Deny log on as a service**, remove it from there. The device's local security policy is the wrong place for this change, since Group Policy overwrites edits made locally.